A user about to reprice swaps in TRES Finance sees the effect on each transaction before any value is altered. The preview is a five-column table: TX Identifier, Outflow Total, Inflow Before, Inflow After and Adjustment. In one sample row, an outflow of $1,234.56 against an inflow of $1,230.00 brings the inflow to $1,234.56, an adjustment of +$4.56. Claude draws this view from the orchestrator script's stdout summary and/or the plan JSON. It is Step 5, "Preview the Reprice Plan", of the tres-asc845-swap-reprice-skill in the TRES Finance plugin for Claude Code.